# Test specification: a `set_effort()` helper for Claude API conversations

The helper under test changes effort in the middle of a cached conversation. It uses per-message effort (beta `mid-conversation-output-config-2026-07-01`), which is an empty system message carrying an `output_config`. In Python:

```python
def set_effort(messages, level):
    messages.append({"role": "system", "content": [], "output_config": {"effort": level}})
```

**Test 1: the top-level setting is untouched.** Assert that the request's top-level `effort` is identical before and after the call. Changing it invalidates the messages cache, and the appended message avoids that invalidation.

**Test 2: the model is on the list.** The helper may run for Claude Fable 5.2, Claude Mythos 5.2, Claude Fable 5.1, Claude Mythos 5.1, Claude Opus 5, Claude Opus 5.6, Claude Opus 5.5, Claude Sonnet 5.6, Claude Sonnet 5.5, and Claude Haiku 5.5 with thinking on. A separate assertion covers the platform, because availability depends on that too.

**Test 3: append once, never move.** The API accepts a lone effort message at any position. The harness should still add it after everything already sent and resend it at the same index in later requests.

**Test 4: timing after tool results.** The change applies to later turns. When the message follows a turn made only of `tool_result` blocks, the test expects the new effort to wait for the next user turn that brings new input.

**Test 5: a neighbor with content.** Put the effort message next to `{"role": "system", "content": "Answer in French."}`. The positional freedom ends here, and both messages must follow the placement rules for mid-conversation system messages: come after a `user` message (or an `assistant` message ending in server-tool use), end the list or precede an `assistant` turn, and never be `messages[0]`.